**What's solid enough to base an MCP server allowlist on?**

An `origin` paired with `verified_origin: true`. In Inference hooks (Claude Enterprise only), both sit in the `tool_info` object on each call in a tool call frame. `verified_origin` is `true` only when Anthropic connects to the server itself; `false` just means unconfirmed. A tool name or `tool_info.type` isn't enough, since another tool can carry identical values. In Python:

```python
info = block["tool_info"]
confirmed = (info.get("origin") == "https://mcp.crm.example.com"
             and info.get("verified_origin") is True)
```

`origin` covers scheme, host and any non-default port, and it may be a private address or `localhost`. When it's missing, the origin is unknown, which isn't the same as safe.